**Q: What exactly do I type for the "Think more ambitiously" exercise in AI Fluency for Scientists, and where?**

In lesson 32 of this beta Claude Academy course, go to your course chat and send Claude this prompt:

```
Pick one of my experiments from my folder and walk me through how I can think more ambitiously here.

Give me three versions, each ambitious in a different way:
- Altitude: what outcome is this really for, and what would going after that outcome directly look like?
- Depth: what would the most thorough version look like, done as the best person in the world would do it?
- Range: which other fields' methods would change what's possible here?
```

The prompt has Claude choose the experiment from your folder. Afterward, read the response and give Claude your feedback.